After an upgrade to his `hello-tabs` mod, a Claude Code plugin with two tabs and a counter, Kofi removed all the redraw code. The counter updates by itself, but pressing a tab button no longer switches the content.

He had moved only `count` into `$.state`, the reactive session state that redraws a site whenever a value it read is written. `tab` is still a module-level variable, and Claude Code can't tell when a variable in the module changes. Values left in variables still need an explicit redraw. That's why `hello-tabs` keeps its `redraw` function, a wrapper around `$.ui.invalidate('ui.render')`, for the tab buttons.

```javascript
// count is in $.state: writing it redraws the pane
onPress: () => update($, count, (value) => value + 1)

// tab is a variable: ask for the redraw
onPress: () => {
  tab = 'two'
  $.ui.invalidate('ui.render')
}
```